**Q: These demos are in an Anthropic GitHub repo, so an entry in claude-code-playground is an officially supported Anthropic product, right?**

No. The entry README template in the claude-code-playground repository ends with a footer that says otherwise: "Shared as-is as part of claude-code-playground. Not an official Anthropic product; no support or maintenance is implied. See the root README and LICENSE." The footer makes three points: the entry is shared as-is, it is not an official product, and readers should not infer support or maintenance. The root README it points to adds that the Anthropic DevRel team maintains the repository, but examples may break as Claude Code, the Claude API and the models change.